After finding that a few staff members had wired their own tools to their gateway tokens, Aisha, an IT administrator at a university research lab, started reading logs every week and emailing each person she caught. She would rather have the requests refused up front.

Claude apps gateway offers a setting for this, `require_loaded_settings`. Turning it on rejects most programs other than Claude Code that use a developer's gateway token.

The setting rejects most such programs, not all of them, and the gateway can't verify which program is signing in. Aisha therefore keeps a lighter review of the `inference` audit events, the gateway's JSON records of served requests. There, an unexpected `user_agent` (Claude Code v2.1.340 or later on the gateway server), an unusual `client_ip`, or `request_id_from_client` set to `true` can point to another program.